**Traffic classes get separate break profiles**

Traffic classes are the distinct paths by which an application talks to the Claude API, for example an interactive chat path and a background agent loop. In a preserved-thinking migration, which removes history edits that invalidate `thinking` blocks on models such as Claude Fable 5.1, each class counts as its own harness, even when one API key serves all of them. The break profile, the fixes and every validation are therefore run once per class rather than once per project.